`speed` is a setting on an entry in the `fallbacks` field of server-side fallback, the beta Claude API feature that retries a refused request on another model. Setting it to `null` runs that entry's attempt at standard speed and standard prices:

```json
"speed": null
```

An attempt that runs in fast mode follows Fast mode pricing instead.